Claude, Anthropic's family of models, powers the core of Hostinger Horizons, the AI website and web app builder from the web services company Hostinger. According to Anthropic's case study, which does not name a specific model version, Claude interprets a user's description and generates a website from a single API call. The generated site comes complete with a codebase, layouts, professional copy and an SEO (search engine optimization) structure.